# Code sessions and Cowork sessions compared under `disableSideloadFlags`

`disableSideloadFlags` is a managed Claude Code setting that rejects sideloading flags such as `--plugin-dir`. It also changes what the Claude desktop app hands to local sessions. The app manages some plugins itself, including plugins synced from claude.ai and plugins that an organization deploys through the app. When the key reaches a device through MDM, OS-level policy or a managed settings file, the app stops passing those plugins to Code sessions and Cowork sessions on the user's machine.

The two session types lose different things.

| | Local Code session | Local Cowork session |
| :- | :- | :- |
| App-managed plugins | Not passed | Not passed, but the skills inside them stay available |
| Skills enabled for the user's claude.ai account | Session starts without them | Stay available |
| MCP servers from `org-plugins` plugins (Claude Desktop on 3P) | Stay available | Stay available |
| Failed at startup before Claude Desktop | v1.37937.0 | v1.44121.0 |

In Code sessions, plugins that Claude Code installs from marketplaces listed in managed settings still load.

The `org-plugins` row holds for Claude Desktop on 3P and for plugins deployed to the device's `org-plugins` directory. Their MCP servers remain usable because the desktop app makes those connections itself.

The last row describes older releases. On Claude Desktop versions below the numbers shown, the session did not start with reduced plugins. It failed at startup.